A marketing campaign has wrapped up, and Sofia wants Claude to stop having the campaign tools in two Slack channels and one workspace while keeping them everywhere else they are in use.

Those tools come from a Claude Tag bundle, and the bundle's page is where she can withdraw it place by place. Sofia, an Owner in her Claude organization, opens the bundle on the **Bundles** tab and finds **Where it applies**. For each place that should lose the bundle, she turns off its switch. For a workspace or a channel there is a second route: open the place's row menu and choose **Remove from bundle**. With either route she finishes by selecting **Save changes**.

Threads that are already running keep the skills, plugins, and custom instructions they started with, so Sofia confirms the result in a new top-level thread.